PostHog's connector for Claude does more than run analytics queries. Its Claude marketplace listing says users can build and manage dashboards and insights, control feature flags, run and monitor experiments, and create and analyze surveys. The same listing adds tracking errors, exploring logs and monitoring LLM costs to what the connector lets a user do.